**Q: I'm looking through the Anthropic Terraform provider and found something called `anthropic_beta_vault`. What does it actually manage?**

It manages a vault, which stores credentials for use by agents during sessions. The `anthropic_beta_vault` resource is part of the Anthropic Terraform provider, the tool that manages an Anthropic organization and its Claude Managed Agents resources as code. The provider's only official source address is `anthropics/anthropic`, and `terraform init` installs it from the Terraform Registry for any configuration that uses `source = "anthropics/anthropic"`. Anthropic ships the provider as a public beta and warns that breaking changes may require updates to your configuration, so a vault definition written today may need edits as development continues.